Knowing who a coworker is turns out to be only half the job for an executive assistant drafting a message on her manager's behalf. She also needs to know how that person likes to be contacted and what history they have with the project.

The memory-management skill in Anthropic's productivity plugin keeps that kind of material in three folders: `memory/people/`, `memory/projects/` and `memory/context/`. They hold rich detail, such as full profiles, history and context, for when it is needed to execute a task.

The skill's own example shows the split. The short `CLAUDE.md` file says that Todd is Todd Martinez and that PSR means Pipeline Status Report, while `memory/people/todd-martinez.md` adds that he prefers Slack and is direct. The assistant records such details in these folders so they are available when a draft is written.